**I assume Claude can launch a new scan through the Local Falcon plugin, not just read old results. Correct?**

Yes. Among the tools on Local Falcon's Claude marketplace listing is `runLocalFalconScan`, whose name indicates that it runs a scan. Two more tools handle the reading side:

```
runLocalFalconScan
listLocalFalconScanReports
getLocalFalconReport
```

Judging by their names, `listLocalFalconScanReports` lists scan reports and `getLocalFalconReport` fetches a report. Watch the naming if you refer to these tools directly: the list tool includes the word "Scan", while the get tool is simply `getLocalFalconReport`, without it. Together these three are scan tools of the Local Falcon plugin, which its listing describes as an AI visibility and local search intelligence platform.